The owner of a board-game rules helper wants to try a newly launched Claude model this week. In the editor, autocomplete on the Java `Model` class doesn't offer it, and the developer is ready to report that the switch must wait.

No waiting is needed. In the Anthropic Java SDK, the typed `Model.*` constants lag model launches, so a recent model may have no constant yet. `MessageCreateParams.builder()` also has a `.model(String)` overload, which takes the model id as plain text and works for every model id:

```java
import com.anthropic.models.messages.MessageCreateParams;

MessageCreateParams params = MessageCreateParams.builder()
    .model("claude-opus-5-6")
    .maxTokens(16000L)
    .addUserMessage("Explain how trading works in a four-player game.")
    .build();
```

Moving the rules helper to another model then means changing the string passed to `.model(...)`, whether or not a matching constant exists.